NVIDIA OpenShell v0.1.2 includes a policy advisor guide, released under the Apache License 2.0. Anthropic's claude-quickstarts repository carries that guide without changes in the folder `managed-agents/self-hosted-sandboxes/openshell-policy/sandbox/openshell-skills/`. One of the two copied files is the SKILL.md for the skill called `openshell-policy-advisor`, so its text is NVIDIA's. The folder's README says to replace the files with the same ones from whichever OpenShell release is being run.